The Enterprise seat is the single, all-inclusive seat type of the Claude Enterprise plan, priced per user per month and including Claude Code access. It replaces the Chat and Chat + Claude Code seat types that some existing usage-based Enterprise organizations still have. At such an organization's next contract renewal, the plan transitions automatically and all users move to the Enterprise seat. Its fee covers access only, with usage billed separately at standard API rates.